Setting `isLocalDevMcpEnabled` to `false` stopped holding back one feature for organizations that manage a third-party (3P) Claude Desktop deployment through the Enterprise Admin Console. The change came on 2027-01-05 in v20.24353.0. The feature that runs despite that value is Claude in Chrome, and the way to keep it disabled is to switch it off in the console itself.